**Q: Guardz plugin for Claude: how many tools, and what are they called?**

There are nine. The Guardz plugin, which brings clients' Guardz security data into Claude, has these tools on its Claude marketplace listing:

- `guardz_explain_incident`
- `guardz_explain_issue`
- `guardz_find_identities`
- `guardz_find_tenant`
- `guardz_list_devices`
- `guardz_report_missing_capability`
- `guardz_search_incidents`
- `guardz_search_issues`
- `guardz_search_tenants`

Every name starts with the `guardz_` prefix. Three of the names use "search", two use "explain" and two use "find", while "list" and "report" each appear once. Note the singular in `guardz_find_tenant` and the plural in `guardz_search_tenants`.